**Q: Env var, `/project`, settings file, org default. If they name different claude.ai Projects for usage reports, which one does Claude Code send?**

Outside cloud sessions, Claude Code sends the first of these that has a valid value:

1. The Project that Anthropic's servers assign, for a Remote Control session running a claude.ai Project's thread
2. The `CLAUDE_CODE_ATTRIBUTION_PROJECT` environment variable
3. A Project you set with `/project`, unless your administrator set `attributionProject` in managed settings
4. The highest-precedence settings file that sets `attributionProject`
5. Your organization's default from `attributionProjectPolicy`

At step 4, an invalid Project ID makes Claude Code skip the lower settings files and go to the organization default. Cloud sessions ignore this order and send only the server-assigned Project.